**Tabletop drill: name the next click**

Use this drill to rehearse a risk detection response in Claude Managed Agents. One person reads each situation aloud, and the administrator names the action.

**Round 1.** *An email says that an agent has been flagged.*
Click **Review flagged agent** in the email. Without the email at hand, select the risk on the **Risk detection** page. The findings appear grouped by session.

**Round 2.** *The finding concerns a support triage agent with a high-risk session. The excerpt suggests that the agent obeyed instructions hidden in a ticket, but you want to see what came before and after.*
Open the excerpt and click **Open session** to read the entire session.

**Round 3.** *The full session confirms it, and you want the agent stopped while you work.*
On the findings page, click **Pause agent** and confirm. Say the cost out loud first: the sandboxes of all the agent's sessions end, and resuming won't bring them back.

**Round 4.** *What change does this agent need?*
Turn off the tools that it doesn't need.

**Round 5.** *You want Claude Code to make the change, but you want to see the instructions first.*
Under **Fix with Claude Code**, click **Show full prompt** and read it. Then send it to Claude Code with **Open in**.

**Round 6.** *The fix is applied, and the existing sessions are updated.*
Click **Resume**, then confirm with **Resume agent**.